A professor who runs a consumer protection clinic has a worry before the semester begins. Judges sometimes order written updates on where a case stands, and she does not want a student's draft of one to slip past her.

The legal-clinic plugin in Anthropic's claude-for-legal repository covers this in the supervision routing of its `status` skill. A court-ready status report, the formal version in caption format, is always flagged if the clinic's formal review queue is enabled. The reason given is that it is a court filing. Students generate it with:

```
/legal-clinic:status court
```

The condition matters: the "always flagged" rule is stated for clinics that have the formal queue turned on. The supervision style is recorded in `~/.claude/plugins/config/claude-for-legal/legal-clinic/CLAUDE.md`. Separately, the draft's banner reads "Court filings ALWAYS require professor review before filing".